IDC Research (IDC), described by Anthropic as a global leader in technology intelligence for more than 60 years, worked with Anthropic to bring its IDC Quanta platform into Claude. Anthropic announced the integration in an article dated October 28, 2026, and said it was available to IDC customers that day. The same article reported a second development: IDC had rolled Claude out across its own company, where teams were using it every day.